**Availability and coverage are separate questions**

When a Claude Enterprise organization applies the HIPAA configuration, its Business Associate Agreement (BAA) with Anthropic extends to Claude Code (local mode) and Cowork (local mode). Local mode means Claude Code in the terminal, Claude Code in the Code tab of Claude Desktop, or Cowork in Claude Desktop. Each feature then has two properties. Availability is whether members can use it. Coverage is whether the BAA applies, and only covered features may process protected health information (PHI).

Some features are both available and covered. Voice dictation, transcription, voice mode, and read-aloud belong to this group in local Claude Code and Cowork sessions. So does bypass permissions mode, which lets Claude act with fewer approvals in the terminal and the Code tab; it is available unless managed settings turn it off. Coverage means only that the BAA applies, and whether to allow bypass permissions mode is the organization's own decision.

Other features work without any action from an Owner and still fall outside the BAA. A local MCP server, which a member configures on their own computer, is available unless managed settings or the Claude Desktop policy turn it off, and it is not covered. Claude Code run through an LLM gateway or a custom base URL is likewise available and uncovered, and such sessions run without the HIPAA configuration. Owners should tell members to keep PHI out of both.

For a third group, coverage never comes up, because the feature can't be used while the configuration is applied. Claude Code Review, which reviews GitHub pull requests, is one example. Claude Security, the managed service that monitors repositories, is another.